The owner of a small bicycle repair shop has read several general articles about getting websites ready for AI agents, and none of them tell her what to do with her own booking page. She wants advice drawn from what that page actually contains.

WebMCP Evaluator, a plugin listed in the Claude marketplace, is aimed at this need. It reviews one public HTTPS page and returns what its listing calls "an actionable, detailed review and build plan" for making that page ready for AI agents. According to the listing, the plan rests on the page's own content, "not generalized advice." She adds the plugin to Claude and has it review her booking page's address. The page has to be public and served over HTTPS, and a review covers one page.